Setting encryption keys or buckets for just one user profile on Claude Models on Google Cloud (Google managed) calls for a token with the `user:developer` or `workspace:developer` scope, not `org:admin`. The request is `POST /v1/user_profiles/{user_profile_id}/providers/google/data_controls`. Its Admin API counterpart, addressed by project number and sent with an `org:admin` access token, is `POST /v1/organizations/providers/google/projects/{project_number}/data_controls`. A Claude Console organization treats each as a sensitive action, a request that changes data storage or protection.